**Does Claude Duet stop if I close the app?**

It can keep going. Claude Duet (research preview) works on its own computer in the cloud, so a task can continue after you close the app and step away. When something is ready, or when it needs your review, you receive a notification.

For that to reach you, turn on notifications, which is one of the setup steps for Claude Duet. Its messages always go to your main thread, and with notifications enabled you also see them on your phone. If you ask for a research brief and then close the app, for example, the notification is how you learn that the brief is ready to look at.